**Q: I'm writing a text adventure on the Claude API with "explore" and "combat" states, each with its own tools. What's the standard design if I care about caching?**

Don't exchange tool sets when the state changes. Tools render first in the prompt, so every swap invalidates the whole cache, story history included. Keep one fixed list and express the state in one of two ways. You can pass the mode as message content, such as text saying that combat has begun. You can also give Claude a tool that records the mode transition.

Whichever you pick, serialize the tools deterministically by sorting them by name, because a reordered list invalidates the cache just as an added or removed tool does.